Is it safe to change something in an earlier turn of a Claude API conversation? That depends on the kind of edit and on the model, because certain edits are checked on certain models and the consequence of failing is stated per model. These are preserved thinking's prefix checks. A developer who edits past turns can learn the checked edits, the affected models and the handling for both outcomes from `https://platform.claude.com/docs/en/build-with-claude/preserved-thinking/prefix-checks.md`.